# Vibe AI in the Claude Marketplace

Vibe AI is a plugin listed in the Claude marketplace. Its listing sums it up in one line: "Transcripts, summaries, action items, and memos from your Vibe Bot and Vibe Dot meetings". A user adds the plugin to Claude so that this meeting material can be used in a conversation.

## Where the material comes from

The listing names three ways that meetings and calls are captured: with Vibe Bot, with Vibe Dot, or with the Vibe AI app. From those captured meetings and calls, the plugin pulls three kinds of information, namely what was said, what was decided and what was assigned.

## What a user can do with it

According to the listing, the Vibe AI plugin supports four activities. A user can search transcripts, and the search runs across meetings. The summary and the outline can be retrieved for any meeting. Action items can be found together with the people who own them. Finally, memos that the user captured on the go can be looked up.

## An example question

To show the plugin in use, the listing suggests asking Claude "what did we decide in Thursday's client call". That question concerns a decision, one of the three kinds of information that the plugin pulls from captured calls. The listing states that the answer comes from the user's Vibe AI record.